**Claude Haiku 5.5 versus Claude Haiku 4.5: token counts**

Claude Haiku 5.5 does not count tokens the way Claude Haiku 4.5 does. It shares the newer tokenizer (the component that divides text into tokens) with Claude 4.7 and later models. Feed identical text to both Haiku versions, and Claude Haiku 5.5 counts approximately 30 percent more tokens. The figure is an approximation, so it should not be treated as an exact conversion factor.